A passing signature doesn't finish the handling of an ID token from a Claude sign-in, a feature in beta. An app might have set its library to ES256, switched itself to RS256 in the Claude Console, or verified the signature with its own code. In each case one more step remains after the signature is verified: checking the ID token's claims.